**`enableArtifact` in Claude Code**

`enableArtifact` is a Boolean Claude Code setting that controls the Artifact tool, which publishes session output as a private web page on claude.ai. Setting it to `false` turns the tool off for every session that the settings file applies to. By default the key is unset, and the tool then follows the availability of the user's account.

```json
{
  "enableArtifact": false
}
```